A thread in a Claude Managed Agents (beta) session can stop taking input for several reasons, and not all of them are failures. It may have hit an unrecoverable error, or it may have been archived, which the server does on its own for a workflow run's threads. An advisor thread reaches this state at the close of its consultation. The event type reporting such an ending is `session.thread_status_terminated`.